Every festival day, a film festival's Claude agent writes a screening schedule to a file, and the organisers' Java backend has to find that file once the agent stops working. The developer knows the run's ID and nothing else.

Claude Managed Agents calls that run a session, and its files can be listed by using the session ID as the scope. In the Anthropic Java SDK, build `FileListParams` with `.scopeId(session.id())` and the beta `.addBeta("managed-agents-2026-04-01")`, pass it to `client.beta().files().list(...)`, and loop over `page.autoPager()`.

```java
var page = client.beta().files().list(FileListParams.builder()
    .scopeId(session.id())
    .addBeta("managed-agents-2026-04-01")
    .build());
for (var entry : page.autoPager()) {
    System.out.println(entry.id() + " " + entry.filename());
}
```

Timing matters here: output files can take a few seconds to be listed after the session goes idle, so a schedule absent from an immediate listing may appear shortly. The list also holds any files mounted into the session.